The Wrong domain or ID topic for MCP tunnels in Claude Enterprise has one job: correcting a value that setup stored. It applies when the domain or the ID recorded during a tunnel's setup turns out to be incorrect, and it treats that recorded value as something an operator can fix afterward. A neighboring topic, Setup repairs, handles different work, namely running setup again or revoking an unused certificate authority (CA), the credential that signs the proxy's server certificate.